**I assumed the Claude Tag Activity page keeps a running log of every task and who requested it. Which tab is that on?**

That log doesn't exist. Claude Tag has no per-action log of every task and who asked for it. What the Activity page does record is who set up each routine: on the **Scheduled work** tab, choose **View details** from a routine's **⋮** menu, and the dialog shows **Created by**, the member who set it up. The page opens for Owners of the Claude organization.

To follow up on one specific action, trace it through its attribution instead. For example, a commit or pull request from the Claude GitHub App links back to the Slack thread it came from, and anyone in that channel can read the thread.